**Question:** The gold answers for my Claude API eval are sitting in a file, used only for grading. A colleague wants to submit them *as if Claude had written them*. What would that accomplish?

**Answer:** It tests your plumbing. That run is called an oracle: the reference answers, or any variant that should score near 100%, pushed through the entire pipeline, runner and grader included. If the oracle doesn't pass, the harness or the grader is broken, and the model has nothing to do with it. Pair it with a second run, a null baseline that ought to fail, such as empty output. Do both before the first full pass, while a wiring mistake still costs you almost nothing.